**Why is `option.WithConfigQuiet` deprecated in the Anthropic Go SDK, and will my logs get noisy if I stop using it?**

The warning it hid won't come back, because it no longer exists. In v1 of the Go SDK, passing an API key together with a profile, for example, sent the key and logged a warning. `option.WithConfigQuiet` was the variant that suppressed that warning.

Go SDK v2, which uses Claude API version `2026-10-21`, removed the warning. With nothing left to silence, `option.WithConfigQuiet` behaves identically to `option.WithConfig` and is marked deprecated. Replace it with `option.WithConfig`. That option is a credential option, so in v2 it must be the only credential you pass to `anthropic.NewClient`.